Mindsets, skills and access are what change an organization through AI, in one account that Claude Academy gives. Mindsets are the ones people hold, skills are the AI-related abilities people can apply to complex tasks, and access is what people have available to them. A leader looking for this three-lever model will find it under the title "Building AI-fluent organizations".